The AWS role of a self-hosted Claude Managed Agents server on the `bedrock` provider needs different permissions depending on which Bedrock API it calls. For the default API, `invoke_model`, they are `bedrock:InvokeModel` and `bedrock:InvokeModelWithResponseStream`. For the Claude in Amazon Bedrock (`bedrock-mantle`) endpoint, the role needs `bedrock-mantle:CreateInference` in place of those two. You move the server to that endpoint by giving the value `messages` to `inference.api`, whose environment variable is `CMA_INFERENCE__API`.